**How readers give feedback on any part of an html-plan plan**

Someone reviewing a plan may want to remark on a single arrow in a diagram, one row of a call tree or one item in a list. On a page produced by the html-plan plugin this needs no added markup from the author, because whatever is visible already counts as a comment target. Besides arrows, call rows and list items, that covers the plan's claims, lines of code, quotes, notes and the mockup elements that carry a `data-ref` attribute.